Before reusing ordinary stop-reason code in a Claude Messages API application, check whether the request lets one turn span several requests. If it does, the standard steps for `refusal`, `pause_turn`, `tool_use`, `model_context_window_exceeded`, and `max_tokens` are the wrong ones to follow. The beta feature that enables such turns is Resumable Messages, and it defines the procedure to use for those five values of `stop_reason`.